**`id` on delete responses is deprecated (Anthropic Ruby SDK)**

`id` on delete responses was deprecated step by step in the Anthropic Ruby SDK, replaced by ID fields named after the deleted resource. Version 2.21.0 (2026-12-14) added `skill_id`, `message_batch_id`, `telemetry_destination_id` and similar fields. Version 2.23.0 (2026-12-18) made the change for Claude Tag delete responses, and version 2.24.0 (2026-12-21) extended it to more delete responses.